`make pki` and `make gateway-up` are consecutive steps in starting the containerized NVIDIA OpenShell gateway of Anthropic's openshell-policy quickstart. The first creates the gateway's CA (certificate authority), its server and client certificates, and a JWT key. The second starts the gateway on `127.0.0.1:18670`, which is the loopback of Docker Desktop's Linux VM, and registers it for the OpenShell CLI.

```sh
make pki
make gateway-up
```